**What's the SDK shape for filtering by chat and session tags? I'd rather not build bracketed URLs by hand.**

Use the `tags` filter and nest each key and its values under `claude_apps`. This applies to usage and cost reports in the Claude Platform Usage and Cost Analytics API (tag reporting is in beta, header `analytics-usage-cost-2026-08-24`), with the SDK or the `ant` CLI. In JSON:

```json
{"claude_apps": {"cost_code": ["CC-4410"]}}
```

Names vary by language. The filter is `--tags` in the `ant` CLI and `Tags` in C# and Go. The nesting key is `claudeApps` in Java and PHP, and `ClaudeApps` in C# and Go. The SDK and the CLI also encode keys and values for you.